# Five Misconceptions About Server-Side Fallback

Each claim below is a wrong assumption about server-side fallback, the Claude API beta (header `server-side-fallback-2026-07-01`) that retries a refused request on another model.

**"No `fallback` block means that my requested model answered."** Sticky routing, which sends later requests that set `fallbacks` straight to the conversation's fallback model, produces no such block. Those turns show `fallback_message` in `usage.iterations` and no entry for the requested model.

**"Output that I never saw is free."** A non-streaming response starts with the `fallback` blocks, followed by the fallback model's content. If the first model refused partway through, its output is omitted and the fallback model starts without it, but `usage.iterations` reports it and it is billed.

**"The fallback model sees everything already streamed."** After a mid-stream refusal, `message_start` has named the requested model, the open block closes, and the `fallback` block arrives. The new model continues from `text` blocks only and leaves the other blocks in `content` unread. A request with a schema might get no fallback here. In either mode, Resumable Messages applies different rules to which blocks stay.

**"Streaming makes no difference to schema requests."** When the requested or a fallback model is later than Claude 5.5, two cases end in a refusal only on a stream: a strict tool call that the refusal cuts off, and a JSON output format after text was delivered.

**"`fallbacks: "default"` can pick any model."** With a schema and a requested model of Claude 5.5 or earlier, it skips models later than Claude 5.5, so the refusal can stand. Such a model must be listed in `fallbacks`, and its attempt can, rarely, stop with `schema_enforcement_failed`. Listing one alongside a strict server tool other than code execution returns a 400 error.